More than $10 billion in damages for injury victims, across more than 200,000 resolved cases, is the record that Anthropic's customer case study gives for law firms using EvenUp. Underneath that personal injury platform, the reading of records, the extraction of facts and the reasoning are done by Claude models, while the personal injury data, domain knowledge and proactive automated workflows come from EvenUp itself.